**Decision guide: filling a gap in an alts brief**

The /alts-brief skill, part of Anthropic's Claude for Financial Advisors plugin, reads a client's alternative investments from iCapital, Addepar and CAIS. When something is missing, its instructions to Claude depend on what kind of gap it is.

**Did all three platform reads return `NOT CONNECTED`?** The Connector Placeholder Convention applies. Claude says where it would call the platform once that connector is available, then offers the advisor a fallback: upload a statement or export (PDF/CSV), or paste position details. The brief is written without waiting. Its position table holds one row of "— pending [source]" cells with no invented fund or figure, each flag is named with what it lacks, and questions go in the close after the file exists.

**Are the fund name, strategy or vintage missing?** The skill says Addepar returns these and iCapital may return none of them. The acceptable substitutes are the advisor, an uploaded statement or a document in the firm's document store. Inference is not acceptable.

**Are lockup or liquidity terms missing?** This is expected, because a lockup end date, redemption windows or gates, or "committed capital, no redemption" for a drawdown fund usually appear in the fund's documents. A standard lockup is never assumed. The cell reads "not available", with the platform's own words, if a read answered without the terms. It reads "— pending [source]" if nothing has answered yet or an error intervened.

**Is a performance metric missing?** It is "not available" when the platform answered without it and pending when an error blocked it. A guess, a dash suggesting zero or a different metric may not stand in. MOIC (multiple on invested capital) and TWR (time-weighted return) are often requested and often absent, and Claude is to say so instead of presenting TVPI (total value to paid-in).